An IT lead at a travel agency has set her booking agent's permissions carefully, but she realizes those settings live inside the agent. If an intruder took over its environment, what would stop calls to her internal services? A contractor suggests pasting in one fixed key.

Anthropic's Zero Trust for AI Agents guide says tool access must also be controlled outside the agent level, and that the easiest way is to require authentication for tools. It gives two options: certificate-based authentication on an API interface, or short-lived tokens bound to the calling agent's identity. The contractor's idea is ruled out, since the guide states that "Static API keys are not acceptable for tool authentication, even at Foundation," its Foundation level. She should pick certificates or short-lived, identity-bound tokens instead.